**`admin.write_keys` and `admin.read_keys`**

These two settings hold the keys that the Claude apps gateway admin API accepts in an `x-api-key` header. A key in `admin.write_keys` grants full access, and a key in `admin.read_keys` grants `GET`-only access. Every key carries an `id`, which shows up in the audit log as `admin-key:<id>`. For that reason Terraform, CI, and each other automation should have a key of its own.

```bash
-H "x-api-key: $GATEWAY_ADMIN_WRITE_KEY"
```